**Q: Auth error from a meeting-ai tool in Claude. Which skill deals with that?**

That is meeting-ai-setup, one of the skills included in the Meeting.ai plugin in the Claude marketplace. An authentication error from a meeting-ai tool is among the situations its description names. The skill is also intended for a user who wants to connect Meeting.ai, or who is asked to sign in or authorize. A fourth case is workspace switching: when someone asks how to change the workspace that the Meeting.ai connector uses, meeting-ai-setup is the skill that applies.